**Does the `ant` CLI refresh `ANTHROPIC_AUTH_TOKEN` in the background? I was planning to export it once in the morning and work all day.**

It doesn't. The token that you export during an admin session is short-lived, and nothing renews it in that environment variable. When requests start to return 401, work through two steps.

First, rerun the export, which gets a new token if the old one has expired:

```bash
export ANTHROPIC_AUTH_TOKEN=$(ant auth print-credentials \
  --profile admin --access-token)
```

Second, if requests still return 401, sign in again with the same `ant auth login` command that you used originally, such as `ant auth login --profile admin --admin`. Then rerun the export so that the shell holds the new token.